# Code review: a team's Claude Code hooks after 2.1.329

A reviewer checked a team's hooks against Claude Code 2.1.329 (November 19, 2026) and left three comments.

**1. The PreToolUse guard does not block when it errors.** The team's command hook is meant to refuse certain tool calls, including those made by scripts in Code Mode, the mode in which a script makes the tool calls. The author assumed that a crash in the hook would stop the call. Version 2.1.329 ended that behavior: an erroring PreToolUse hook no longer refuses a script's tool call, just as it does not outside Code Mode. Add this to the hook:

```
"onFailure": "block"
```

The setting applies to command, HTTP and MCP tool hooks.

**2. The Stop hook looks for the wrong label.** It reads `background_tasks` and treats entries listed as `shell` as covering the scripts of Monitors. The release changed Stop and SubagentStop hooks to list a Monitor's script as `monitor`, not `shell`. The hook has to check for `monitor` to find those scripts, and the SubagentStop hook needs the same edit.

**3. Users will see more about these hooks.** No code change is required here, but two warnings arrived in the same version. The trust dialog gained a warning that says where a folder's hooks are declared. For hooks placed in managed settings, a failure to load produces a warning in the conversation in Claude Desktop and other non-interactive hosts. If a colleague reports that warning, the managed hooks did not load, and that is the first thing to fix.